Priya runs a logistics company's agent fleet on her own servers. One job has been grinding through a shipment reconciliation that is no longer needed, and her habit so far has been to log into the machine and kill the process by hand.

The Claude API has a beta endpoint for this: Stop Work. In a self-hosted environment, a work item is a unit of work that the environment's worker executes in a self-hosted sandbox. Priya stops one with this request:

```
POST /v1/environments/{environment_id}/work/{work_id}/stop
```

The call initiates a shutdown of that work item, and the shutdown can be graceful or forced. Graceful is the default; sending `"force": true` in the body stops the work immediately instead. The reference examples include the header `anthropic-beta: managed-agents-2026-04-01`.